The `params` property of a beta tool runner (Claude TypeScript SDK, `client.beta.messages.toolRunner`) contains the conversation through the most recent completed turn. A turn that broke mid-stream is absent from it, since it was never appended. The old runner is of no further use once consumed, as it cannot be iterated twice. A replacement built from `params` sends only the failed turn again and leaves finished tool calls alone.

```typescript
runner = client.beta.messages.toolRunner({ ...runner.params });
```